Sending a compliance API key in the `Authorization` header, after the word `Bearer`, is how Anthropic's example request proves its identity when reading an organization role from the Claude API. The full header is `Authorization: Bearer $ANTHROPIC_COMPLIANCE_API_KEY`, where the shell variable holds the key. That request leaves out `x-api-key`, a header marked optional for this operation. The operation in question is Get Compliance Role, served at `GET /v1/compliance/organizations/{org_uuid}/roles/{role_id}`.